**The strongest single mitigation against prompt injection**

Classifiers that detect injected instructions are only part of a defense, so an agent still needs a check before it does something that cannot be undone. A purchase, a sent message, a submitted form or a change to data should wait until the user confirms it. However well the classifiers perform, Anthropic ranks this pause as the most effective single mitigation. Its May 13, 2026 article on computer and browser use with Claude refers to the practice as human-in-the-loop for high-stakes actions.